A consultant opens PowerPoint on his Windows laptop and finds his Claude Office add-in chat history empty. The day before, he had switched Office over to his personal Microsoft login.

His history is probably not lost. On Windows, the add-in's storage path includes the signed-in Office account. When Office is signed into a different account than the one the chats were created under, the add-in reads a different folder and the history looks gone.

The fix is to sign Office back into the original account. The history comes back on its own, with no copying needed. The export guide in the claude-for-msft-365-install plugin says this case is worth checking first, because it needs no recovery at all.